Someone designing the pacing logic for a service that calls Claude will want to know how the Claude API applies its per-minute caps on requests and tokens. Knowing the caps themselves, which come from the organization's usage tier, is one half of the picture, and knowing the method is the other. The method that the Claude API uses for rate limiting is the token bucket algorithm.